**Lab exercise: inspecting a Claude API response in a Python shell**

The goal of this lab is to look at one reply from Claude Opus 5.6 as an HTTP response, as a `Message` object and as converted data. It needs the `anthropic` package and credentials in the environment.

*Part 1: keep the HTTP layer.* An ordinary `client.messages.create(...)` hands back the parsed `Message`. Inserting `.with_raw_response` before `.create` gives a raw response instead, which is the form to use when headers or other response metadata matter.

```python
import anthropic

client = anthropic.Anthropic()
raw = client.messages.with_raw_response.create(
    model="claude-opus-5-6",
    max_tokens=1024,
    messages=[{"role": "user", "content": "Hello"}],
)
print(raw.headers.get("request-id"))
```

*Part 2: recover the message.* No second API call is needed. Parsing the raw response produces the same `Message` that the plain call would have returned.

```python
message = raw.parse()
```

*Part 3: read the ID from the object.* The SDK fills `_request_id` from the `request-id` header, so expect a value shaped like `req_018EeWyXxfu5pfWkrYcMdjWG`. The underscore looks like a privacy marker but is not one here: the property is public and fine to log.

```python
print(message._request_id)
```

*Part 4: convert it.* A message is a Pydantic model, and two helpers turn it into other forms.

```python
print(message.to_json())
print(message.to_dict())
```

The first serializes the model, and the second yields a plain Python dict.

*Check your understanding.* If a program needs only the request ID, which call is enough? The plain `messages.create()` is, since every response object exposes `_request_id`. Reach for the raw form when the headers themselves or other metadata are wanted.